**Q: I've built retrieval systems before and would normally reach for a bigger embedding model. Why does the Claude tool-search example use such a small one?**

Three reasons led the Claude Cookbook recipe "Tool search with embeddings" to SentenceTransformer's all-MiniLM-L6-v2. It is lightweight and fast, with 384 dimensions per embedding versus 768+ for larger models. It runs locally, so embedding needs no API calls. And it is sufficient for tool search, meaning the job of matching a natural-language request to relevant tool definitions.

The small model is not a requirement, and you can experiment with larger ones for better accuracy. The Python recipe loads it in one line, and the model is downloaded from HuggingFace on first use:

```python
embedding_model = SentenceTransformer("sentence-transformers/all-MiniLM-L6-v2")
```